Tomasz manages a theater box office and wants the words "Sold Out" to appear slowly in a Slack GIF, then melt away again. Anthropic's slack-gif-creator skill, which Claude can load to make animated GIFs for Slack, handles this with its fade in/out concept for things that gradually appear or disappear.

Two methods are given. One creates an RGBA image, whose alpha channel controls transparency, and adjusts that channel across the frames. The other mixes two images with PIL's blend function:

```python
Image.blend(image1, image2, alpha)
```

The direction of alpha sets the effect. Taking alpha from 0 to 1 fades in, and taking it from 1 to 0 fades out. Tomasz's sign would climb from 0 to 1 in the opening frames and return from 1 to 0 at the end.